A technical writer has been asked to review the instructions that the company's ticket-answering AI agent follows. He wants to find where those instructions are written and how they become a real, running agent.

In the Linear × Claude Managed Agents quickstart from the anthropics/claude-quickstarts repository, the agent is defined in `agents/linear-assistant.md`. That file's frontmatter is the configuration and its prose is the system prompt, so the prose is the part he reviews. The agent's environment is defined in `environments/linear-assistant.yaml`. The `ant` CLI turns both files into resources:

```bash
ant apply agents environments
```

`ant apply` reads the two files and shows the plan. It creates the agent and the environment once the user approves, then writes their IDs to `claude-lock.json`, which is where the Linear bridge reads them.